Priyesh, a network engineer, wants to be sure that Claude Desktop on third-party (3P) won't try to pull pieces of itself from `downloads.claude.ai` once it is installed from the offline package. His firewall blocks that host, and he'd rather not see attempts in the logs.

The offline installer has the VM workspace bundle and the Claude CLI binary built in. In Claude Desktop 19.28495.1 or later, with `disableAutoUpdates` set to `true`, the app doesn't turn to `downloads.claude.ai` for a component that the offline installer includes. Both conditions matter, so he should confirm the version and the setting. The model catalog is a separate matter: the app keeps requesting it from `downloads.claude.ai` unless he sets `modelCatalogEnabled` to `false` or points `modelCatalogUrl` at an internal mirror.